**`RefusalFallbackMiddleware` in the PHP Claude SDK**

`RefusalFallbackMiddleware` is PHP's client-side refusal fallback middleware (beta), which retries refused Claude requests using a fallback list. Its state object can be passed as the `fallbackState` request option or as the constructor's `state`:

```php
$state = new BetaFallbackState();
```

The PHP-only `onFallback` option has no default. When set, it's called ahead of each retry and receives the refused message, the fallback entry, and that entry's index.